`xhigh` and `max` are effort levels, set through `output_config.effort` in the Claude API, that cannot be paired with thinking turned off on Claude Opus 5, Claude Sonnet 5.5 or Claude Haiku 5.5. A request to any of these three models that combines either level with thinking off fails with a 400 `invalid_request_error`. With thinking off, the highest level these models accept is `high`. Claude Opus 5 and Claude Haiku 5.5 turn thinking off with `"disabled"`, and Claude Sonnet 5.5 does so with `"between_tools"`.